PDF Tools, according to its Claude marketplace listing, works with many PDF types: forms, contracts, research papers, technical manuals, invoices, financial statements, scanned documents, municipal packets and encrypted PDFs. The listing says the plugin is best for people who need more than a viewer. Its examples are operators processing forms, lawyers organizing contracts, accountants handling tax documents and researchers reviewing papers.